`allow_excluded_organizations=true` and `organization_ids[]` are the two Analytics API parameters that let a Claude for Government tenant usage key (beta) read around an excluded organization, meaning one whose **Config** settings keep these keys out. Without them, a request covering an excluded organization fails with a 400 error. The first parameter reads the other organizations:

```http
GET https://<claude-for-government-host>/gateway-api/v1/organizations/analytics/cost?starting_at=2026-10-01T00:00:00Z&ending_at=2026-11-01T00:00:00Z&allow_excluded_organizations=true
x-api-key: <your-tenant-usage-key>
anthropic-beta: analytics-usage-cost-2026-08-24
```

The second lists the organizations to read. Any organization missing from that list, such as one created later, is left out of the response with no error.